Users of an accounting assistant complain that it goes silent at month end. When Claude calls both a quick invoice lookup and a ledger reconciliation that takes minutes, nothing happens until the reconciliation is over, and the accountant's follow-up question sits unanswered.

The cause is how ordinary tool results work on the Claude Messages API: Claude gets none of a turn's tool results until the slowest call returns.

Async tools change this. The application declares the wait tool in `tools`, returns the invoice as usual, and answers the reconciliation call at once with `status: "running"`. While the reconciliation runs, Claude can call the other tools, tell the accountant what's happening, and answer the accountant's next message. The outcome goes in a later `tool_result` for `toolu_02`.

```json
{ "role": "user", "content": [
  { "type": "tool_result", "tool_use_id": "toolu_01", "content": "Invoice 4410: paid" },
  { "type": "tool_result", "tool_use_id": "toolu_02", "content": "Reconciliation started.", "status": "running" }
] }
```